Someone who spots an unclear or incorrect passage in the documentation for Anthropic's PHP client library should suggest the change by opening an issue. That guidance comes from the CONTRIBUTING.md file in anthropics/anthropic-sdk-php, the GitHub repository of the Anthropic SDK for PHP. The documentation in question is published at platform.claude.com/docs/en/api/sdks/php.